The ingest, read, maintenance, media-erasure, verify, transcripts and review roles are created for every Enterprise Frontier Safeguards (EFS) bucket on Amazon S3, whether or not each gets used. Having all seven IAM roles means a later decision about what the bucket keeps requires no update to the setup. Two have notable limits. Through the transcripts role, Anthropic writes, lists and permanently deletes objects under `transcripts/` but cannot read a transcript. Through the review role, it cannot read a transcript either, nor write, change or delete your responses.